Which restriction to use on messages between Claude Code sessions depends on what you want to stop. To review a message before it goes to a cloud session or to a Remote Control session on a different machine, turn on `isolatePeerMachines`. To keep a session from taking in what other sessions send it, give `crossSessionInbound` the value `refuse`. To take away Claude's ability to send at all, write a permission deny rule naming `SendMessage`, the tool Claude uses for cross-session messaging; that rule also ends messaging to subagents and agent-team teammates.